Lena maintains an internal tool that keeps a record of her team's stand-up, which repeats every weekday on Zoom. She is choosing which value should label each record, and the number she uses to look the call up seems the obvious pick. The partner-built Zoom plugin for Claude advises otherwise in the best practices of its "Meeting Details with Event Subscription" guide: "Use meeting UUID for tracking". A UUID is a universally unique identifier. The guide's stated reason is that it is more reliable than the meeting ID for recurring meetings. Lena's stand-up is exactly that case, so she keys her tracking records on the UUID. She should note that the guide's complete dashboard example stores meetings by meeting ID, using `String(payload.object.id)`, so following the recommendation means changing that key.